**My dev server runs on the remote box in a Claude Desktop SSH session. Why won't localhost:3000 open on my laptop?**

Claude Desktop leaves port forwarding off on its SSH connection to the remote machine, so nothing carries that port to your computer until you set it up. Open a terminal on your own computer and forward the port yourself. This example forwards port 3000 from a machine that you reach with `ssh devbox`:

```bash
ssh -N -L 3000:localhost:3000 devbox
```

Once it connects, the command prints nothing, which is normal. Keep it running and browse to `http://localhost:3000` to see the dev server. Replace `devbox` with your own host.